A real-estate listing tool has been serving one brokerage through Claude Platform, with no workspace linked to that brokerage. The brokerage now holds its own bucket, and the developer wonders how to point the brokerage's existing requests at it.

With Enterprise Frontier Safeguards (EFS), a customer who has no linked workspace gets a new one, and any existing traffic moves to it. In the Claude Console, the developer follows **Create workspace** on the Workspaces page and selects **Use this workspace exclusively for one of your customers**, **Enterprise Frontier Safeguards**, the brokerage's bucket for both storage settings, and any key. Through the Admin API, the fields are `user_profile_id`, `safeguards_storage`, `transcripts_storage` and, with a registered key, `external_key_id`. A customer who already has a linked workspace follows a separate procedure for that case.